The last cacheable block is where the Claude Messages API puts the breakpoint when prompt caching runs in automatic mode. An application may need the cached prefix to end somewhere else, at a block of its own choosing. Fine-grained control of that kind comes from setting `cache_control` on the individual content blocks themselves rather than once at the top level of the request. Markers placed this way are called explicit cache breakpoints.